**What `resources-and-prompts.md` advises about using resources and prompts**

`resources-and-prompts.md` is a reference file of the `build-mcp-server` skill, which ships in the `mcp-server-dev` plugin in the anthropics/claude-plugins-official repository. It covers the two Model Context Protocol (MCP) primitives other than tools. Its starting position is that most MCP servers only need tools, the primitive Claude calls. It advises developers to reach for resources (data the host pulls into context) or prompts (slash commands or menu items the user picks) when the shape of the integration doesn't fit "Claude calls a function."